A tabletop-game marketplace keeps money in its own Rust struct, a floating-point dollar figure with a currency label. Its developer hopes to hand that struct straight to the call that limits what an agent run may spend.

For a Claude Managed Agents session budget (beta), the Anthropic Rust SDK has its own money type, `BetaMonetaryAmount`. It is made with `BetaMonetaryAmount::builder()`. The `.amount(...)` method takes a string of cents, and `.currency(BetaCurrency::Usd)` marks the value as US dollars. The developer therefore converts the dollar figure to whole cents and passes it as text, so $5 becomes "500":

```rust
use anthropic::types::beta::{BetaCurrency, BetaMonetaryAmount};

let cap = BetaMonetaryAmount::builder().amount("500").currency(BetaCurrency::Usd).build();
```

The finished value is wrapped as `BetaManagedAgentsBudget::limit(cap)` and given to `.budget(...)` on `SessionCreateParams`. That happens at creation, because an existing session can't have a budget added.